Elena lets her coding agent work through cleanup chores while she reviews test results on another screen. She used to be pulled back by confirmation boxes for risky deletions, for commands sent to the background, and for odd-looking Windows paths.

Claude Code 2.1.218 changed how auto mode treats those cases. The dangerous-rm, background-`&` and suspicious-Windows-path checks no longer open permission dialogs. The auto-mode classifier, the component that decides on actions in auto mode, adjudicates them instead, so the commands are still judged but Elena isn't the one asked.

Plan mode with auto changed in a similar way. Previously it prompted for Bash commands that the static analyzer can't prove read-only. From Claude Code 2.1.218, those commands go to the auto-mode classifier rather than producing a prompt.